**Switching single sign-on modes: which Claude Enterprise scripts survive**

An organization that moves to SCIM provisioning may wonder which of its automations will keep running. A report that only lists members is safe, and so is a tool that ends a member's sessions. Those rely on the two kinds of Admin API request that succeed in every single sign-on mode of Claude Enterprise: reads, and signing a member out everywhere through `POST /v1/organizations/users/{user_id}/sign_out`, which is in beta. Scripts that invite people, change roles or remove members need a review, since the identity provider's control can turn those into 400 responses.